`print_sentiment_scores`, the sentiment tool in the Claude Cookbook's JSON extraction recipe (April 3, 2024, Anthropic Python SDK), was run with `claude-haiku-5-5` on this text: "The product was okay, but the customer service was terrible. I probably won't buy from them again." The tool input that came back, read from `content.input`, gave the negative score the highest value:

```json
{
  "positive_score": 0.1,
  "negative_score": 0.7,
  "neutral_score": 0.2
}
```